**Q: Network home dir is over quota, Claude Code login broken. Fix?**

There are two steps, and the order matters because Claude Code can't save a login until there is space for it.

1. Delete files you no longer need on the filesystem that holds `~/.claude`. If you pointed Claude Code at another configuration directory with the `CLAUDE_CONFIG_DIR` environment variable, clear space on the filesystem holding that directory instead.
2. Sign in again. Inside a Claude Code session, type `/login` at the prompt. From your shell, run:

```bash
claude auth login
```

This fix is for the case where requests fail with `API Error: 401` because a full network filesystem, or a full quota on it, stops Claude Code from writing `.credentials.json`.